A front-end developer is building a browser app for a book club network, where the whole interface loads as one page, and a phone version is planned next. He asks whether one random check value is enough when members connect their Zoom accounts.

The OAuth best practices in the Zoom plugin, a partner-built plugin in Anthropic's knowledge-work-plugins repository, recommend combining the `state` parameter with PKCE for mobile and single-page (SPA) apps. The two cover separate risks. `state` is a random value verified in the callback that provides CSRF (Cross-Site Request Forgery) protection. PKCE protects against authorization code interception. In the plugin's example, the request to `https://zoom.us/oauth/authorize` carries `state`, `code_challenge` and `code_challenge_method=S256`. In the callback, the app verifies `state` and then exchanges the authorization code together with the `code_verifier` for tokens.